Version 2.0.0 of the Anthropic Ruby SDK is the first release to use Claude API version `2026-10-21`. Every request to the Claude API uses an API version, and with this SDK it is the one that was current when the SDK's major version was released. Moving to a new API version therefore means upgrading to a new major version of the SDK.